Whenever Claude tells it to slow down, a grocery delivery app's usage loader throws away its progress and walks through every page of records again from the start. Long runs never finish.

The loader reads from the Compliance API on Claude Platform, and no restart is needed. A 429 Too Many Requests response means that the refused request returned no data, so the pagination cursor (the marker of where the next page begins) from the last successful page is still correct. The loader should keep that cursor unchanged, wait the number of seconds in the `retry-after` header, and resend the request.

```http
HTTP/1.1 429 Too Many Requests
retry-after: 25
```

With this response, the loader pauses 25 seconds and asks for the same page again. The cursor advances only after a page arrives successfully.